# Decision guide: which status should your OTLP endpoint return to the Claude API?

When the Claude API delivers OpenTelemetry spans to a destination (the OTLP endpoint that you registered), the way a delivery fails decides what the API does next.

| What happens at the endpoint | What the API does |
| --- | --- |
| `408`, `429` or `5xx` response | Retries later, a limited number of times |
| Timeout, invalid address, or connection, TLS or DNS failure | Retries later, a limited number of times |
| `400`, `406`, `415` or `422` to a compressed request | Resends the same spans at once without compression |
| `3xx` redirect | Disables the destination |
| Any other failure | Doesn't retry |

**If the endpoint is briefly overloaded,** answer `429` or a `5xx` status so that the spans get another attempt. This covers short trouble only, since retries are limited and 24 hours with every delivery failing gets the destination disabled.

**If the endpoint can't read gzip,** reject with one of the four fallback codes. Requests normally arrive compressed, with `Content-Encoding: gzip`. After the fallback, later requests to that destination are usually uncompressed for about a day.

**If the endpoint is moving,** edit the destination's URL and don't redirect. Spans dropped while a destination is disabled are never sent afterward.

**If a redirect already disabled it,** fix the cause first. Then click the destination on the Claude Console's OpenTelemetry settings page with the **Workspace** filter on **All**, use **Send test**, and click **Enable**. Export is back in about a minute, and a stale **Failing** state with the old error can remain in the **Delivery** column until the next delivery.